The only lawyer at a hardware startup is a generalist. In one month he is asked whether a new brand name is available, how to answer a letter demanding the company stop using a logo, and whether an engineer's idea deserves a closer look. He worries about not noticing when a question is beyond him.

The IP Legal plugin for Claude covers trademark clearance, FTO (freedom to operate) triage, cease-and-desist drafting and response, DMCA takedowns, OSS (open source software) compliance, IP clause review, invention intake screening, and portfolio tracking. His three requests fall under trademark clearance, cease-and-desist response, and invention intake screening. On his worry, Anthropic says the plugin has "loud guardrails on anything that needs a specialist." It can run in Claude Cowork or the Microsoft 365 add-ins, where he reviews and approves outputs before they move downstream.